**Promptable and non-promptable: the two offering classes on Claude Platform**

Promptable and non-promptable are the two classes for an offering that serves your own customers, called end customers. A promptable offering takes open-ended instructions and returns open-ended output, as a coding assistant does. A non-promptable offering reliably limits one side or both. A meeting recap limits the instructions, a shopping assistant that returns only your listings limits the output, and a fraud check limits both. These limits count only if your product enforces them. The class matters when you offer end customers Enterprise Frontier Safeguards (EFS) or, on certain models, zero data retention (ZDR).